**I've got 60,000 Claude requests with long documents attached, about 400 MB in total. That's under the 100,000 cap, so one batch is fine, correct?**

Not quite, because the request count is only one of two ceilings. In the Message Batches API, a single Message Batch (a set of Messages API requests submitted together for asynchronous processing) can hold up to 100,000 Message requests or 256 MB, and the limit you reach first is the one that applies. Your 60,000 requests are within the count, but 400 MB exceeds the size limit, so the work needs at least two batches. The reverse also happens: 150,000 very short requests could total well under 256 MB and still have to be split.